**Q: I assumed Nomura Research Institute only started paying attention to Claude when it signed on as a reseller. Is that so?**

Not by its own account. Nomura Research Institute (NRI), a Japanese launch partner of Anthropic's reseller program for the Claude Partner Network, said it has valued Claude's safety and performance since 2023. NRI also said it has halved document review time, boosted development productivity with company-wide Claude Code adoption, and supported many clients. These results are NRI's own claims, made in its statement on the program's launch. Looking ahead, NRI said it will accelerate its clients' business expansion through the program.